An office manager at a pediatric practice wants to hand Claude some administrative work and sees that she could run it on her own computer or in the cloud. The practice is on Claude Enterprise, has enabled HIPAA, and has accepted Anthropic's Business Associate Agreement (BAA). She would like to choose the option that the agreement includes.

The product is Cowork, and the desktop option is the one that qualifies. Cowork in Claude Desktop is eligible under the BAA once the HIPAA configuration is applied. The Primary Owner applies that configuration to Claude Code (local mode) and Cowork (local mode) as a step separate from enabling HIPAA, and without it Cowork is not covered. Cowork in the cloud is not covered under the BAA. She should confirm that the configuration is applied, then work in Claude Desktop.